An agent auditing a museum's photo archive fetches catalog records for hours, and its conversation keeps swelling. The developer sees two possible remedies, dropping old lookups or condensing everything so far, and asks which one Claude Platform offers.

It offers both, as separate features, and each pairs with the memory tool, which lets Claude save files that persist outside the context window.

Context editing clears specific tool results on the client. It suits the case where old catalog lookups are the bulk to remove.

Compaction works on the server. When the conversation approaches the context window limit, it automatically summarizes the whole conversation.

The two differ in scope (chosen tool results or the full conversation) and in location (client or server). With either one, the agent can record its archive findings in files under `/memories` and read them back on demand.